**Python: `runner.until_done()`**

`until_done()` is a method on the tool runner in Anthropic's Python SDK. The runner is a beta helper that executes tools and sends their results to Claude in a loop, and this method hands back the final message so that you don't have to iterate. Here `get_weather` and `calculate_sum` are tools already defined with the `@beta_tool` decorator, and the model is `claude-opus-5-6`:

```python
client = anthropic.Anthropic()
# ...
runner = client.beta.messages.tool_runner(
    model="claude-opus-5-6",
    max_tokens=1024,
    tools=[get_weather, calculate_sum],
    messages=[
        {"role": "user", "content": "How is the weather in Oslo? And what's 8 + 34?"}
    ],
)
final_message = runner.until_done()
for block in final_message.content:
    if block.type == "text":
        print(block.text)
```